**Q: If I stop between phases in the Claude Code Migration Kit, do I lose progress? Also, the prompts say "use a workflow" and I don't know what that means.**

Stopping is free. At each sign-off gate, a workflow runs its phase to completion, returns the evidence and exits. Your sign-off is the act of kicking off the next phase. Every queue in the kit is defined by what exists on disk, so resuming is a re-invocation, not a recovery.

When a kit prompt says "use a workflow," it means running the phase as parallel subagents that complete their work and stop at the gate. In stock Claude Code, that is a Task/Agent fan-out.